# The five block types of the self-hosted Agent Proxy

When sessions call AWS or Google Cloud as the self-hosted Agent Proxy's own identity, the environment variable `SELF_HOSTED_AGENT_PROXY_BLOCK_DANGEROUS_CLOUD_CALLS` selects which types of call are refused, on a best-effort basis. The value `all` selects every type. Four types are deny categories, and the services named here are examples.

The `secrets` type covers Secrets Manager, the Systems Manager API, and KMS on AWS, and Secret Manager, Parameter Manager, and Cloud KMS on Google Cloud. The `credentials` type covers STS and IAM on both clouds, some AWS calls that return another service's token, and Google API keys, `setIamPolicy` calls, and services such as Cloud Build and GKE. The `compute` type covers EC2, EBS, and Compute Engine calls that write or that read a VM's serial console output or screenshots. The `storage` type covers S3 copies, S3 batch deletes, and some Cloud Storage copies.

The fifth type, `read-only`, refuses everything outside a short list. AWS keeps S3 `GetObject`, `HeadObject`, `HeadBucket`, `ListObjects`, `ListObjectsV2`, and `GetBucketLocation` on a bucket's or access point's own host. Google Cloud keeps `GET` and `HEAD` reads and BigQuery queries and jobs. Since a Secret Manager read is a `GET`, pair `read-only` with the other types or set `all`.

Listing any type also fails some indirect calls, such as AWS CloudFormation calls, form bodies sent to Google APIs, and Google Cloud batch requests. That matters because a Claude Tag bundle's method and path limits see only the visible request, while batches and copies can act on other reachable objects.

BigQuery escapes even `all`: jobs can export, or write wherever the identity has write access. Limit BigQuery roles to BigQuery Data Viewer and BigQuery Job User, which still allow exports, and constrain destinations with VPC Service Controls.